Imagine Claude writes a spreadsheet with the code execution tool, the Claude API pauses the turn with `pause_turn`, and your manual loop resumes it. Whether the spreadsheet still exists depends on the resume request: without a reference to the earlier sandbox, the turn continues in a new container and the earlier files are gone. The same applies when the container came from the web tools' dynamic filtering. From the first response that has a `container` onward, every later request should pass the last `container.id` received in its `container` parameter.